An ORM model in a construction-estimating tool instantiates nested objects by default, so a record of Anthropic's access with no resource information comes out as `{"id":null,"parent":null,"type":null}`. Hash checks fail on a large share of records. The Access Transparency transparency log (beta) on Claude Platform expects something else in the leaf, its hashed form of an event. When the Activity Feed event omits `actor` or `resource_details`, or serves either as `null`, the leaf holds a bare `null`. Many access events carry no `resource_details`, so their leaves contain `"resource_details":null`.

When an object is served, it has exactly its defined keys: `type` and `email_address` for `actor`, and `type`, `id` and `parent` for `resource_details`. Both `actor.email_address` and `resource_details.parent` are always `null`. A served `{ "type": "message", "id": "msg_01HXAMPLE12345678" }` becomes:

```json
{"id":"msg_01HXAMPLE12345678","parent":null,"type":"message"}
```